**Q: I noticed the S&P Global Sales/BD tear sheet's financial table shows gross margin and skips EBITDA and net income. I take it that's deliberate, because of the audience?**

Yes. The Sales/BD reference in the S&P Global plugin's tear-sheet skill holds that gross margin, not EBITDA and not net income, is the right single profitability metric for a sales audience. It gives two reasons. Gross margin is intuitive, and the reference glosses it as "how much they keep after direct costs". It also signals business health without requiring finance literacy. In the Financial Snapshot table, gross margin % is the one profitability row, alongside revenue and employees.